Choosing one new model for all saved threads is the job facing the maintainer of a farm irrigation planner. Most threads came from Claude Opus 5 and Claude Haiku 5.5, and a few from Claude Mythos 5.2. The candidates are Claude Sonnet 5.6 and Claude Opus 5.6.

Preserved thinking decides the outcome, because a replayed `thinking` block is used only if the current model reads blocks from its producer. Both candidates read blocks from Claude Opus 5.5, Claude Sonnet 5.5, Claude Haiku 5.5, Claude Opus 5 and earlier Opus, Sonnet and Haiku models. Claude Opus 5.6 additionally reads those of Claude Sonnet 5.6, Claude Fable 5.2 and Claude Mythos 5.2.

Either model keeps the reasoning in the majority of threads, while only Claude Opus 5.6 keeps it in the Claude Mythos 5.2 ones. The behavior of the two 5.6 models has not yet been observed directly.